# How to create a classic project in Claude Cowork

A project in Claude Cowork groups related tasks into one workspace. These steps apply to classic projects.

**1. Update the app.** Projects in Cowork require the latest version of Claude Desktop. Download or update it at claude.com/download.

**2. Check which experience you have.** Look at the message box. If it no longer shows "Chat" and "Cowork" options, you have the new Claude experience, which combines chat and Cowork, and some steps may look different. The new experience is available on Pro, Max, and Ultra plans, and on Team and Enterprise plans where Chat and Cowork unified is turned on.

**3. Open Projects.** Find Projects in the left navigation panel. If you have the new look and it isn't there, open your library and select the "Projects" tab.

**4. Click "+"**, or "New" if you see that instead. Three options appear.

**5. Follow one option.**

- "Start from scratch" sets up a new folder with instructions and files.
- "Import from project" shows a "Search projects in Chat…" field. Click into it for a drop-down of recent projects, or type to search all of them. Pick a single chat project, since bulk upload is not supported. Name the new Cowork project, choose where to save it on your computer, and click "Create". The files and instructions of the chat project are transferred into the new Cowork project.
- "Use an existing folder" makes a folder on your computer the project's context. After selecting the folder, name the project, choose where to save it on your computer, add instructions, attach any additional files, and click "Create".